When the review-reputation skill in Anthropic's Small Business plugin fetches PayPal disputes opened in the reporting window, it expects trouble on wide date ranges, noting that PayPal throttles those aggressively. Claude is told to stop at the first rate-limit error, write this line in the Sources block that closes the run, and carry on:

```
PayPal: rate-limited — not included
```

Silent retries are ruled out. Claude should suggest a narrower window instead.